Anthropic's page "Enterprise Frontier Safeguards on Amazon Bedrock" addresses organizations that will use Enterprise Frontier Safeguards (EFS) themselves, and it directs them to AWS for access and setup of the beta. It is not the right starting point for a company that wants to offer EFS to its own customers. Such a company follows a different guide, titled "Offer Enterprise Frontier Safeguards on Amazon Bedrock."